**Who can actually use a Managed Agents vault? I assumed each one was tied to a single agent.**

The boundary is the workspace. In Claude Managed Agents (beta), whoever can start sessions in a workspace can reference its vaults. Workloads with different trust levels should therefore keep their vaults in separate workspaces.

Confine each workload to one workspace as well. Where you can, use a Workload Identity Federation rule enabled only in that workspace. It gives your application short-lived Claude API access tokens, so no long-lived Claude API key exists to leak. Where federation isn't possible, use an API key scoped to that one workspace.